In a garden-design app, Claude looks up plant data with tools, reasons about sunlight and soil, and writes a long planting plan. The front end shows a spinner until the full Messages API response arrives, so the developer added a fake progress bar to keep users from leaving.

Streaming messages can replace that workaround. With streaming, the model starts sending its response before the output is complete, and the Messages API delivers it incrementally with server-sent events. The stream includes text, tool use and extended thinking deltas, where a delta is an incremental piece of content. The app can process each piece as it arrives, update the screen in real time, or do other work in parallel. This can significantly improve perceived responsiveness. The metric to watch is time to first token (TTFT): the time from sending the prompt until the model generates the response's first token.